An open HubSpot deal whose closedate has already passed counts as stalled or slipped in the Pipeline section of the business-pulse skill, part of Anthropic's Small Business plugin. That section also lists new leads (createdate in the window), wins this week (closedate in the window, stage closed-won), and total deal amount per stage. Since `get_crm_objects` works only with explicit IDs, the skill runs these queries through `search_crm_objects`, with type=deals for the stage breakdown.